An attorney sees the list of investigation sources before it is saved. Claude builds the list from the investigation type, shows it, and asks whether it fits the matter, offering to mark inapplicable items N/A and inviting any extra sources specific to the situation. Writing to `sources-checklist.yaml` in the investigation folder comes after that presentation. This order of work is set by Step 3 of Mode 1 (opening a new matter) in the internal-investigation skill, one of the skills of the employment-legal plugin in Anthropic's claude-for-legal GitHub repository.